`messages` in a Python SDK call to the Claude Messages API can list prior turns, each one a dictionary with a `role` and a `content`:

```python
message = anthropic.Anthropic().messages.create(
    model="claude-opus-5-6",
    max_tokens=1024,
    messages=[
        {"role": "user", "content": "Hello, Claude"},
        {"role": "assistant", "content": "Hello!"},
        {"role": "user", "content": "Can you describe LLMs to me?"},
    ],
)
print(message)
```

The first two entries are the history, a greeting and its answer. The third is the new question that `claude-opus-5-6` responds to. History is included because the API is stateless by default.